**My refresh handler for Claude sign-in has one catch-all branch that logs the user out. Is that too blunt?**

Yes. Signing in with Claude (beta) pairs each refresh error with its own fix, and only one of these three needs a new sign-in:

| Error | Meaning | Fix |
| --- | --- | --- |
| `invalid_scope` | You asked for a scope the person didn't approve, or one not allowed for your app | Omit `scope` or send only approved scopes; enable a disallowed scope on the **Permissions** tab |
| `invalid_grant` | The refresh token expired or is no longer valid | Sign the person in again |
| `invalid_client` | The client assertion failed, or **Offline access** is off | Check the assertion; turn **Offline access** back on if it's off |

For no response, a 429 or a 5xx, retry with the same `refresh_token`, honoring any `retry-after` header.